**Versions 0.52.0 and 0.58.0 of the Anthropic TypeScript SDK**

Version 0.52.0 of the Anthropic TypeScript SDK, released on 2025-05-22, added the Claude 4 models, the Files API, the code execution tool and the MCP (Model Context Protocol) connector, among other things. Version 0.58.0, released on 2025-08-05, added the model `claude-opus-4-1-20250805`. It also removed older deprecated models from the SDK.